File uploads from Code sessions are a capability of the built-in browser in Claude Desktop on third-party (3P), the deployment in which model requests go to an organization's own inference provider. In Claude Desktop 19.39161.0 or later, Claude can take a file stored on the device and upload it to a page open in the built-in browser while it works in a local Code session. Organizations that use the Enterprise Admin Console should know that uploads might not be available to their users.